Max, Ultra, and Team are the Claude plans that carry monthly API credits. The credits are meant for use on the Claude API, and the plan holder claims them in order to use them. Because the Claude API has no free tier and new accounts come without free credits, claiming a plan's included credits is one of the ways to get started on the API.